**Q: What did Thomson Reuters' leadership say about how Claude Cowork changes what people do?**

Joel Hron, CTO of Thomson Reuters, commented on both scale and the human role. He said that Claude Cowork "helps teams do work at a scale that was hard to justify before." On what people do, he said the human role becomes "validation, refinement, and decision-making. Not repetitive rework." His remarks appear in Anthropic's guide "Deploying Claude across your organization," which describes how Thomson Reuters piloted Claude Cowork with Claude Enterprise across teams that don't typically build software.